Hana maintains the sign-in service behind her studio's asset library, which artists reach from Claude Code as an MCP server using OAuth. Her service sends people back after the browser step without identifying itself in the redirect, and she wonders whether Claude Code will reject that.

The answer depends on what her server advertises. During an MCP OAuth sign-in, Claude Code runs an issuer check: it compares the `iss` parameter in the redirect with the issuer in the server's OAuth metadata. A redirect that carries no `iss` parameter passes this check. The exception is a server whose metadata sets `authorization_response_iss_parameter_supported`. For such a server, a redirect without `iss` makes Claude Code fail the sign-in.

If Hana sets that metadata field, her redirects therefore need to carry `iss`, with the same issuer that the metadata advertises.